Installing the `anthropic` gem alone is not enough when a Ruby application reaches Claude through AWS or Google Cloud with the Anthropic Ruby SDK. On Amazon Bedrock the dependency differs by client: `Anthropic::BedrockClient` requires `aws-sdk-bedrockruntime`, whereas `Anthropic::BedrockMantleClient` requires `aws-sdk-core`. Claude Platform on AWS, through the beta `Anthropic::AWSClient`, relies on `aws-sdk-core` too. Both Google Cloud clients, `Anthropic::VertexClient` (Google managed) and the beta `Anthropic::GoogleCloudClient` (Anthropic managed), depend on `googleauth`.